Suppose a Go service and a Ruby service both call the Claude API, and both need OpenTelemetry tracing, retries, streaming, and error handling. Neither team has to pick a different language to get them, because built-in support for all four ships in every Anthropic client SDK. Type safety and idiomatic interfaces are likewise part of each SDK, including the ones for Python, TypeScript, C#, Java, PHP, and Rust (beta).